**Given a URL and told to plug it in**

Kofi, a backend developer, received a web address from a teammate with the message "connect this to Claude Code." He started a `claude` session and began wondering where to paste it.

The address belongs to a hosted MCP server, a service that offers Claude Code additional tools over the Model Context Protocol. Registration happens with `claude mcp add`, and that command belongs in the terminal, not inside a `claude` session, since the server is configured before the conversation starts. For the Claude Code documentation server the command is:

```bash
claude mcp add --transport http claude-code-docs https://code.claude.com/docs/mcp
```

Here `--transport http` says the server is hosted at a URL rather than run as a local process. `claude-code-docs` is a name Kofi picks, and the final argument is the URL. For his teammate's server he keeps the same shape and swaps in his own name and that address.